# Code Review: A Guarded Mode Switch for Claude Code Managed Settings

**Goal of the change:** move a Claude Enterprise organization's Claude Code managed settings to `rbac_groups` mode, but only if the RBAC Group order (the precedence ranking of role-based access control groups that have settings) is still the one that was approved. The script calls the beta endpoint `POST /v1/organizations/claude_code/managed_settings/configuration`.

Submitted request body:

```json
{
  "mode": {"type": "rbac_groups"},
  "rbac_group_order_version": "rbac_group_order_version"
}
```

**Comment 1.** `rbac_group_order_version` requires `rbac_group_order`, and the reverse holds as well. A conditional switch sends the current order and its version beside the new `mode`, even though the order is staying the same.

**Comment 2.** The array must name every RBAC Group that has settings, once each, highest precedence first. This organization has one such group, so the array has one entry.

Revised body, where the version string stands for the value from the read that this change is based on:

```json
{
  "mode": {"type": "rbac_groups"},
  "rbac_group_order": ["rbac_group_012rppKaSVsmTo6NqRDXQXNF"],
  "rbac_group_order_version": "rbac_group_order_version"
}
```

**Comment 3.** Please handle `409`. That status means the order changed since the read, and the fix is to read it again before retrying with the new values.

**Comment 4.** If a later version of this script needs a new order as well as a new mode, keep it to one request. The endpoint changes the mode, the order, or both in a single atomic write.

**Comment 5.** Confirm that the request sends `anthropic-beta: ce-claude-code-managed-settings-2026-10-06`, since omitting it returns `404`.